Factory, a Claude-powered autonomous software engineering platform, names two delivery capabilities in its Claude Marketplace listing. The first is "Ship end-to-end work," which means delegating features and fixes through tested implementation. The second is "Automate the SDLC," where SDLC stands for software development lifecycle. The listing describes that automation as running from planning and coding to review, incidents and more.